**Dashboard column for each organization's configuration**

*New here. My reporting dashboard shows who's in each Claude organization, and now I'd like to show how each one is configured. Is that buried in the user or role records somewhere?*

Look at a separate endpoint. The Compliance API's directory endpoints describe organizations, users, roles, and groups, while its effective-settings endpoint complements them by returning the data-privacy, security, and capability settings actually in force for one organization. Because it answers for a single organization, a dashboard covering several of them reads the settings once per organization, using the `uuid` values from List organizations. The call needs a Compliance Access Key with the `read:compliance_org_data` scope. An Admin API key returns 403 Forbidden.